Some recurring work depends on things that sit on your computer: changes you haven't committed yet, files stored locally, or tools installed on that machine. When a repeated Claude Code job has to reach those directly, schedule it to run where they are. The option built for that is the desktop scheduled task, which the desktop app runs on your machine.